Hosted on Azure is one of the two ways Microsoft Foundry hosts Claude, the other being Hosted on Anthropic. Which of them can be chosen depends on the model. Claude Sonnet 5.6 is offered under both, so either is a valid choice for it. Claude Opus 5.6 has no Hosted on Azure option on Foundry and runs only as Hosted on Anthropic. The choice also affects tools: Hosted on Azure supports only the basic `web_search_20250305` and `web_fetch_20250910` versions.